Twenty-nine days ahead is the furthest that a Facebook Pages post can be scheduled through this Claude connector, and scheduled posts can be listed or canceled. Other Facebook Pages actions are replying to Messenger messages, editing or deleting posts, uploading images, and publishing text, link, photo, video and Reel posts. All belong to Windsor.ai for Social Media, whose listing notes that each change is confirmed by the user first.